**New to this. I put `cache_control` on my last block, which includes a timestamp, and I never get cache hits. Did I break something?**

Nothing is broken, and `cache_control` is safe anywhere in a prompt. Claude API prompt caching writes only at the block you mark (the breakpoint), though. A block that changes every request, such as a timestamp or arbitrary user input, gets a fresh entry each time and never hits.

Mark the last block that stays identical across requests. One breakpoint at the end of the static content is sufficient in most cases. In Python:

```python
client = anthropic.Anthropic()

response = client.messages.create(
    model="claude-opus-5-6",
    max_tokens=1024,
    system=[
        {
            "type": "text",
            "text": static_instructions,  # identical on every request
            "cache_control": {"type": "ephemeral"},
        }
    ],
    messages=[{"role": "user", "content": timestamp_and_question}],
)
```

Later requests with that same prefix then read the same entry while it is alive.